A mining-survey firm has had a Legacy Zero Data Retention (ZDR) arrangement with Anthropic for some time. Its developer opens the workspace behind a drill-log summarizer, hoping to add safeguards, and can't select the option she wants.

The Claude Console is behaving as designed. On Claude Models on Google Cloud (Anthropic managed), the **Enterprise Frontier Safeguards** card can't be selected for an existing workspace on **Legacy ZDR**. An organization with this arrangement creates a new workspace for Enterprise Frontier Safeguards (EFS, in beta) and selects the card during creation. The summarizer's traffic then goes to the new workspace, where EFS applies to every request to every model. One further case matters: a company that has both a Business Associate Agreement (BAA) with Anthropic and Legacy ZDR should use EFS in a new organization.